**Once a deprecated MCP feature has served its time, who actually deletes it from the spec?**

The Core Maintainers of the Model Context Protocol (MCP) do. Under the MCP Feature Lifecycle and Deprecation policy, they may remove a Deprecated specification feature while preparing a release. One condition applies: the feature's minimum deprecation window must already have elapsed. That window is the number of months, normally at least twelve, that the deprecation proposal says the feature must stay Deprecated, and it is counted from the release, as Current, of the revision carrying the deprecation. Before the window closes, Core Maintainers cannot remove the feature this way. After it closes, removal is permitted but is their decision.